# The Modal Connector for Claude

Modal appears in the Claude marketplace on claude.com, at claude.com/marketplace/plugins/modal. Its listing describes Modal in one line: "Train models, build agents, and serve AI applications at scale on Modal." The integration offered there is a connector, a link through which Claude works directly with a user's Modal workspace. The listing page has an "Add to Claude" button.

Once connected, Claude can do several kinds of work inside Modal. It can run code on both GPUs and CPUs. It can deploy apps and update apps. It can also start Sandboxes, build images, and move files into and out of Volumes. Sandboxes and Volumes, written with capital letters, are Modal's names for two kinds of resource in a workspace.

Two conditions govern all of this activity. The first concerns scope. When the user signs in, they authorize a Modal workspace and particular environments, and everything Claude does through the connector is confined to what was authorized at that point. The second concerns cost. Usage is billed to that same Modal workspace. If Claude runs code on a GPU or starts a Sandbox through the Modal connector, the charge for that usage goes to the workspace the user authorized at sign-in.